"This is a beta tunnel" is a banner on a research preview MCP tunnel's page in claude.ai. After any leak on such a tunnel, these steps cut off its access:

1. An Owner revokes each active Tunnels API key with **Manage keys** under **Tunnels API** on the **Tunnels** page.
2. An Owner removes each custom connector that points at the tunnel domain in **Organization settings > Connectors**.
3. The Owner archives the tunnel, which is permanent.
4. Contact your Anthropic account team.